Until the link is in place, leave your staff's Claude organization alone in three respects: request no zero data retention (ZDR) for it, accept no terms with it, and don't open https://portal.anthropic.com (the Verification Portal) with it. Any one of these can block the link. Select the customer-traffic organization in the portal instead, look under **Programs**, and work through the **Enterprise Frontier Safeguards** card. That card holds the steps for bringing the EFS beta to an internal organization.